A workspace left outside Anthropic's approval can't have your customer-owned bucket attached to it. Anthropic grants that approval, under the Enterprise Frontier Safeguards beta, either organization-wide or for selected workspaces. Sending the Admin API's External Storage attach request for an uncovered workspace alters nothing and yields a 400 whose `error.details.error_code` is `grant_required`. Seeing that same code earlier, while registering or activating the bucket, points at your organization's approval, because no workspace figures in those requests.